**Q: I already have my document split into chunks. How does the Bedrock course get keyword search running on them?**

The Claude Academy course "Claude with Amazon Bedrock" sets up BM25 (Best Match 25) lexical search in Python with its `BM25Index` class. There are three moves: create the store, add every chunk, and search.

```python
# Create a BM25 store
store = BM25Index()

# Add documents to the store
for chunk in chunks:
    store.add_document({"content": chunk})

# Search the store
results = store.search("What happened with INC-2023-Q4-011?", 3)
```

Each chunk goes into `add_document()` wrapped in a dictionary under the `"content"` key. The `search()` call takes the user's question as its first argument and, in this example, `3` as its second.